**Sector guide: where Vambe's Claude-powered agents work**

Vambe is a Chilean startup that builds conversational AI agents for businesses in Latin America. The Claude Platform case study on Vambe describes what the agents do in each of these sectors.

- **Automotive.** Car dealerships use the agents within WhatsApp to qualify leads and to guide customers through vehicle selection, financing options and test-drive scheduling.
- **Healthcare.** Clinics use them for appointment scheduling, reminders and patient follow-ups. Some clinics cut no-shows by up to 60%.
- **E-commerce and retail.** The agents provide personalized product recommendations and real-time order assistance.
- **Education.** Institutions have agents guide prospective students through program discovery, enrollment and financial aid queries.

A named customer outside those four sectors is Aki KB, which rents out storage in Chile. Replies that had taken two to three hours came in seconds once it used Vambe. Its team said it had feared losing the personal touch it was known for, and that Vambe delivered the right mix of technology and human service.

Two findings in the case study are not limited to one sector. The first concerns language: Spanish varies significantly between Mexico, Colombia, Argentina and Chile in slang and in ways of asking the same question, and Claude (no version is named) maintained conversation quality across these regions without separate models or extensive fine-tuning. The second concerns sales: Vambe's customers converted at rates 40-60% higher than with their earlier processes, whether manual or based on prior AI models, and could serve two to three times more customer volume with the same team size.